**Migration checklist: a Java report generator going to Amazon Bedrock**

Use this list when a Java service that calls Claude is being repointed at Bedrock's `bedrock-runtime` endpoint and will authenticate with a bearer token instead of AWS credentials.

**1. Swap in a Bedrock backend.** Put the token in the `AWS_BEARER_TOKEN_BEDROCK` environment variable and let Anthropic's Java SDK read it:

```java
AnthropicClient client = AnthropicOkHttpClient.builder()
    .backend(BedrockBackend.fromEnv())
    .build();
```

If the token has to be supplied in code, make the backend `BedrockBackend.builder().apiKey("your-bearer-token").region(Region.US_WEST_2).build()`.

**2. Pin the SDK for older models.** A model numbered 4.6 or lower, such as `us.anthropic.claude-opus-4-6-v1`, can return a 400 error when it receives API version `2026-10-21`, which is the latest SDK's default. Stay on the last major SDK version before that default.

**3. Keep the features that carry over.** The Messages API, thinking, citations and structured outputs are all supported on this endpoint.

**4. Search for a top-level `cache_control`.** That field requests automatic prompt caching, which `bedrock-runtime` lacks. Rewrite those requests with explicit cache breakpoints, the form of prompt caching that works here.

**5. Find every chart or document passed by reference.** Images and documents cannot use a URL source, and the Files API is unavailable as an input source.

**6. List calls that aren't message requests.** A nightly job built on Message Batches has no counterpart on this endpoint. The same is true of any call to the Models, Admin, Compliance, or Usage and Cost endpoints, so a startup step that queries the Models endpoint has to be removed or redesigned.